**Surely the efficient move is to put my worst-scoring cases in the train set? That's where my Claude prompt needs the most work.**

Hand-picking the train slice from the lowest baseline scores guarantees two problems in a hillclimb (iterative rounds of improving the score).

First, the analyzer, which reads train results and proposes fixes, only ever sees pathological cases. Its fixes target the tail of the distribution and miss the population as a whole.

Second, selecting on low scores brings regression to the mean. Some of those cases scored badly by chance, so they "improve" on re-run by chance alone, and the gain you see is partly an artifact.

Draw the split at random, stratified by `tags[0]`, the first tag on each case.